**Q: Several of us manage Claude Tag, and our configuration looks different from last week. How can I see which settings got modified?**

Check the Claude Tag Activity Feed events. They show which settings a change touched, which answers the question of what changed.

That view pairs well with a second check in the Claude Tag API, which is in beta and open to Claude Enterprise organizations only. Reading what applies in a channel shows each setting and where it comes from. Use the Activity Feed events to learn which settings were affected by a change, and read the channel to see what applies there.